Take a history that ends with a plain user message following a tool exchange:

```text
User:      What's the weather in Paris?
Assistant: [thinking 1] [tool_use]
User:      [tool_result, cache breakpoint]
Assistant: [thinking 2] [text]
User:      [text, cache breakpoint]
```

On certain models the Claude API processes this as though `[thinking 1]` and `[thinking 2]` were never there, because the last user message is not a tool result. The models with this default of keeping only the turn in progress are Claude Haiku 4.5 and, where a platform still serves them, Claude Opus 4, Claude Opus 4.1, Claude Sonnet 4 and Claude Sonnet 4.5.